**Q: `claude mcp add` fails with `not allowed by enterprise policy`, and `/mcp` says `limited by your admin`. Is my server config wrong?**

These messages point to an organization setting. Your organization manages Claude Code from the Enterprise Admin Console, and the **Allow local MCP servers** setting is off. A local MCP (Model Context Protocol) server is one that runs on your own computer. With the setting off, you may see any of these:

- `Your organization blocks MCP servers that run on this computer` in Claude Code
- `limited by your admin` in `/mcp`
- `not allowed by enterprise policy` when `claude mcp add` refuses a local server

The **Managed settings (remote)** row in `/status` also reports when the setting is off. Ask your administrator about allowing the server you need.